**Troubleshooting: an older Claude API integration after the January 2026 changes**

**Symptom: every request to `claude-3-opus-20240229` fails.**
Claude Opus 3 was retired on January 5, 2026, and all requests to it now return an error. Retrying will not help. The upgrade recommended at retirement was Claude Opus 4.5, launched November 24, 2025, which provides significantly improved intelligence at a third of the cost. If you are a researcher who needs Opus 3 itself, you can ask for ongoing API access through the External Researcher Access Program.

**Symptom: a bookmark to `console.anthropic.com` opens a different address.**
This is expected. The Claude Console moved to `platform.claude.com` on January 12, 2026. The old address redirects automatically, so saved links and bookmarks still work.

**Symptom: your structured outputs code uses a different parameter name than newer examples.**
Structured outputs make Claude's responses conform to a schema. When the feature left beta on the Claude API on January 29, 2026, the `output_format` parameter was relocated to `output_config.format`. Teams already on the beta were allowed to keep sending the beta header during a transition period, which explains why both forms appear in code from that time. Move your format setting to `output_config.format`.

**Symptom: you are unsure whether structured outputs need a beta header.**
Check the model and the platform. The January 29, 2026 release covered Claude Sonnet 4.5, Claude Opus 4.5 and Claude Haiku 4.5 on the Claude API, where no header is required. It also brought wider schema support and better grammar compilation latency. On that date, Amazon Bedrock and Microsoft Foundry still offered structured outputs in beta.